Samir designed his app's approval dialog once and uses it for everything: the "Allow" button has focus, and an "Always allow" checkbox sits below it. He would like some requests to be presented more cautiously, but he has no signal for which ones.

The TypeScript Claude Agent SDK can give him that signal. Version 0.3.268 added two optional hints to the options passed to `canUseTool`, the callback through which a host handles permission requests. `defaultToNo` means that the prompt should open on its decline option. `suppressAlwaysAllowRule` means that the prompt should offer no persistent "always allow" choice.

Samir updates his dialog to move focus to "Deny" when `defaultToNo` is set and to hide the checkbox when `suppressAlwaysAllowRule` is set. Both hints are optional, so his dialog also handles requests that carry neither.